**Briefing: the Legal Clinic plugin in the Claude marketplace**

Legal Clinic is a plugin listed in the Claude marketplace at claude.com/marketplace/plugins/legal-clinic. It is aimed at a legal clinic in which students work on client cases and a professor reviews that work. According to its listing, the plugin sets up the clinic, onboards students, runs structured intake, tracks deadlines with malpractice-aware caution, and hands off cases when the semester ends. The listing also describes it as "built within ABA Formal Op. 512."

The plugin's work is divided among skills, each named for the task it handles. Those listed include build-guide, client-comms-log, client-intake, client-letter, cold-start-interview and customize.

Two of these skills show how the work is shared between professor and student.

The first, cold-start-interview, belongs to the professor and is run once, when the clinic is being set up. It covers the clinic's practice areas, its jurisdiction and its supervision style, and it includes an upload of the clinic's handbook or rules. Three supervision styles are named: a formal review queue, configurable flags, and a lighter-touch approach. The skill writes a CLAUDE.md file.

The second, client-intake, handles structured intake. It works from practice-area templates, spots issues that cross from one practice area into another, raises conflict flags and assigns a triage classification. Its output is a formatted case summary. The student analyzes that summary, and the professor reviews it.